**Q: Before I plan around it: which kinds of Anthropic accounts can actually use the Rate Limits API?**

Access follows the Admin API, since the Rate Limits API endpoints are part of it. Three cases matter.

If your company already has a Claude Console organization, you can use the Admin API with that organization.

An individual Claude Console account cannot create an Admin API key as it stands. It must first set up an organization on the Organization settings page of the Claude Console, at `platform.claude.com/settings/organization`.

Organizations on the claude.ai Team plan don't have the Admin API, so that plan gives no route to the Rate Limits API. A company on the Team plan that also has a Claude Console organization should use the Console organization.